A back end that already holds the operator service account's access token can unlink a Linked billing customer with that token, leaving the app's client authentication out of the call. It has to add one thing that the `auth.claude.com` revocation request does without: `anthropic-beta: user-profiles-search-2026-08-30`. The route that works this way in the Claude Platform OAuth beta is the Claude API unlink endpoint, a POST to `/v1/user_profiles/{id}/unlink` on `api.anthropic.com`.